# The ListenerContext Object in the Email-Agent Demo

The email-agent demo in `anthropics/claude-agent-sdk-demos` is written in TypeScript and reacts to mail through listeners, which are scripts whose handler receives an email along with a `ListenerContext`. The demo's UI State and Components Specification proposes extending that context so listeners can work with UI state, meaning structured data kept in a database that survives across sessions and is drawn in the chat by React components.

Most of the context already exists and acts on mail. Five methods take one `emailId` string: `archiveEmail`, `starEmail`, `unstarEmail`, `markAsRead` and `markAsUnread`. Two more take an email ID and a label: `addLabel` and `removeLabel`. Every one of these seven resolves to `Promise<void>`. Beside them sit `callAgent`, which calls an AI agent and resolves to structured output, and `notify`, which sends a notification and returns `void`.

The new member is `uiState`. It carries the same operations that `ActionContext` hands to actions, so a listener can both read and write persistent state.

```typescript
interface ListenerContext {
  archiveEmail: (emailId: string) => Promise<void>;
  starEmail: (emailId: string) => Promise<void>;
  unstarEmail: (emailId: string) => Promise<void>;
  markAsRead: (emailId: string) => Promise<void>;
  markAsUnread: (emailId: string) => Promise<void>;
  addLabel: (emailId: string, label: string) => Promise<void>;
  removeLabel: (emailId: string, label: string) => Promise<void>;
  callAgent: (options: AgentOptions) => Promise<StructuredOutput>;
  notify: (message: string) => void;
  // ... etc

  uiState: {
    get<T>(stateId: string): Promise<T | null>;
    set<T>(stateId: string, data: T): Promise<void>;
  };
}
```

Both `uiState` methods are generic over the state type `T`. A call to `get` yields `null` when nothing is stored under that state ID, and `set` writes the entire object passed to it.